A grant-writing tool for nonprofits has an agent midway through a 40-page proposal when it begins overwriting the wrong documents. The developer reaches for an emergency stop, expecting to collect the draft afterward.

Whether the draft survives depends on the session's storage. In self-hosted Claude Managed Agents, a session without a `/workspace` volume holds its files only in its sandbox, and they disappear together with that sandbox. Pausing the agent ends the sandboxes of its sessions, including idle ones, and unpausing doesn't bring back processes, logs, or files outside a `/workspace` volume.

If this session has no such volume, the draft has to be copied while the container or pod is still running. Use a tool that doesn't follow symbolic links, such as `tar`, and confirm that the copy printed no error.